An HR director preparing a talk on hybrid work wants figures showing that staff and managers have too little time between calls to finish their actual tasks.

A survey by Morning Consult, commissioned by Zoom and cited in Anthropic's case study on Zoom AI Companion, supplies them. It found that 82% of leaders and 72% of employees reported insufficient time between meetings or chats to complete tasks. It also found that over one-third of leaders, 35%, spent three or more hours daily on in-person meetings or email. When the director puts these numbers on a slide, the attribution should say that Morning Consult ran the survey and Zoom commissioned it. The case study presents them as evidence of the time and productivity problems that came with the surge in remote work.